**Can people on my team share the skills they've built with the whole organization in Claude, and which plans get that?**

Yes. Anthropic announced in the claude.com changelog that members can publish a skill or plugin they built to their organization's library in Claude. That library is the shared place where the rest of the organization can find and use what has been published. At the time of the announcement, publishing to the library was generally available on the Team plan, and it was set to come to the Enterprise plan on September 18. Team and Enterprise are the two account types that the changelog entry lists for the feature.